**Q: How do I stop an Okta token that was minted for some other audience from being traded for a Claude API token?**

Add an `audience` match to your federation rule, the Workload Identity Federation setting that determines which Okta tokens Anthropic will exchange. Use the same value configured on the Okta custom authorization server, and Anthropic will reject tokens issued for a different audience. That value is `https://api.anthropic.com`, which Okta writes into the `aud` claim of the access tokens it issues:

```json
{
  "match": {
    "subject_prefix": "0oa1b2c3d4e5f6g7h8i9",
    "audience": "https://api.anthropic.com"
  }
}
```

Here the audience sits next to `subject_prefix`, which holds the service app's Client ID. One field checks who the token was issued for, and the other checks which app it identifies.